Remove Plugin Installation Setting, part of the Plugins API for Claude Enterprise organizations, counts as one of a Plugin's installation-setting writes. All of those writes for a Plugin should be sent one at a time. When several reach the server for the same Plugin at the same time, it handles them one after another, and it can answer some with status `503` and `x-should-retry: true` instead of applying them. A removal answered that way should be sent again after a second or two.